# Worked example: one MCP client, four authorization servers

The Model Context Protocol (MCP) authorization specification, version 2026-07-28, defines three client registration mechanisms: Client ID Metadata Documents (an HTTPS URL as client identifier), pre-registration (client information arranged in advance) and Dynamic Client Registration. A client that supports all of them SHOULD apply a fixed priority order. This example follows such a client through four connections.

**Server A.** The client already holds a pre-registered client ID for this server, whose OAuth Authorization Server Metadata also sets `client_id_metadata_document_supported` to `true`. Pre-registered information ranks first, so the client uses it.

**Server B.** Nothing is pre-registered. The metadata sets `client_id_metadata_document_supported` to `true` and also includes a `registration_endpoint`. Client ID Metadata Documents rank second and Dynamic Client Registration third, so the client presents its metadata URL as `client_id`.

**Server C.** There is no pre-registered information and no indication of Client ID Metadata Document support, but a `registration_endpoint` is present. The client falls back to Dynamic Client Registration. That mechanism exists for backwards compatibility or specific requirements, and it has been deprecated since protocol version 2026-07-28. It remains available for authorization servers like this one, while new implementations should choose Client ID Metadata Documents.

**Server D.** The client has nothing stored, and the metadata advertises neither mechanism. As the last resort, the client prompts the user to enter the client information.

| Server | Priority step reached | Result |
|---|---|---|
| A | 1 | Pre-registered information |
| B | 2 | Client ID Metadata Document |
| C | 3 | Dynamic Client Registration |
| D | 4 | User prompt |